Anthropic's Claude adoption roadmap for financial firms says pilot work should be document-heavy and standard-shape, and it warns against piloting Claude on novel or high-stakes work. In the front office, suitable jobs might be the first draft of a research note, a pitch book section or a credit memo. In the back office, they could be a KYC (know your customer) file review, a regulatory filing or a claims summary.